**Do prompts in Claude Code need to name a tool?**

Someone working in Claude Code can describe a task in ordinary words and usually leave the choice of tool to Claude, which mostly picks among its built-in tools on its own. The situation changes when that person wants to allow or block a capability. Permission rules and similar configuration refer to each tool directly, and that is where exact tool names such as `Read`, `Write` or `WebSearch` get typed out.